A developer at an engineering consultancy merged Claude's descriptions into his stored passages, and his evaluation script can no longer match retrieved text against the expected answers. The Python class `ContextualVectorDB` in the Claude Cookbook guide "Enhancing RAG with Contextual Retrieval" (September 13, 2024) avoids this by keeping the original chunk and the generated context in separate metadata fields:

```python
"metadata": {
    "doc_id": doc["doc_id"],
    "original_uuid": doc["original_uuid"],
    "chunk_id": chunk["chunk_id"],
    "original_index": chunk["original_index"],
    "original_content": chunk["content"],
    "contextualized_content": contextualized_text,
}
```

`original_content` holds the untouched chunk text. `contextualized_content` holds only the short situating description that Claude wrote. The other four fields identify the document and the chunk. The guide's evaluation compares `original_content` with the "golden chunk", the known correct result for a query, and he can restore his own matching by storing these six fields for each chunk.